The defamation template in the claim-chart skill of Anthropic's litigation-legal plugin, which covers libel and slander, ends with a jurisdiction caveat in three parts. It says that per se / per quod distinctions vary by jurisdiction, that some states require a retraction demand as a precondition, and that anti-SLAPP statutes in many states change the burden at an early stage. Like the other templates in the file, its elements are a baseline to be confirmed against the jurisdiction's pattern jury instruction or governing statute.